**Q: I've always set `temperature` and started the assistant's reply for it to steer the format. Both tricks should be fine on Claude Sonnet 5.6, shouldn't they? We're on Sonnet 4.5.**

Both have to go. On Claude Sonnet 5.6, sampling parameters and prefill return errors. Prefill is the name for writing the start of the assistant's reply yourself.

The two steps cover slightly different starting models:

- Remove sampling parameters, such as `temperature`, if you are coming from Claude Sonnet 4.6, Sonnet 4.5, Sonnet 4, or Haiku 4.5.
- Replace assistant prefills if you are coming from Claude Sonnet 4.5, Sonnet 4, or Haiku 4.5.

Claude Sonnet 4.5 is in both groups, so your Messages API code needs each change. A team leaving Claude Sonnet 4.6 has only the sampling step of these two on its checklist.